**Does a blocked colleague need to wait until tomorrow?**

A policy writer on a deadline hits a usage limit at four in the afternoon and messages Imani, the organization's owner. Imani can fix it, but she is about to tell the writer to check back in the morning in case the change needs time to go through.

No wait is needed for this kind of change. Most changes made in the Claude for Government organization admin portal take effect immediately. Changing a user's seat tier (which decides the models they can use and how much), updating a spend limit, or resetting a user's rate limits applies to that user's very next request.

Imani can reset the writer's rate limits and tell him to try again right away. This holds for most changes, not all; settings on the Config page have their own timing for reaching users' Claude applications.